The prospect-intake skill, run as `/prospect-intake`, belongs to Claude for Financial Advisors, Anthropic's plugin of advisor workflows for Claude Cowork. It takes a new prospect's account files, whether statements, exports or screenshots, and cleans and normalizes them into one consolidated view. Three outputs come back from that work: a plain-English summary for the prospect, a detailed analyst handoff from which the full proposal gets built, and a friendly "what to expect" memo that is offered as an email draft once the advisor approves.